Lucía is building her first agent for a small architecture studio. She has no specialist agents to consolidate, and she wants a compact working example of one agent doing everything, with limits on what it can spend and change.

Anthropic's single agent loop kit includes `reference_loop/loop.py`, a small single agent loop meant to be read and copied from. It shows six features:

- parallel tool batches
- skills on demand
- tool search
- budgets
- a write gate
- an optional verifier

For someone with no subagents yet, the kit's README advises starting with one loop, reading this file, and adding tools and skills as testing shows they are needed. Lucía can find it in the GitHub repository `anthropics/single-agent-loop-kit`. The kit is a reference implementation that is not maintained and does not accept contributions.